A museum's only developer finds a Python example in Anthropic's documentation that suits the audio-guide script generator she is building. The example reads an API key, and her museum reaches Claude through its Google Cloud project, where no such key exists.

She can still use the example. Samples of that kind create the Claude API client. To run one on Claude Models on Google Cloud (Anthropic managed), swap two things, the import and the client constructor, for those of the Google Cloud client, which is in beta:

```python
from anthropic import AnthropicGoogleCloud

client = AnthropicGoogleCloud()
```

The client gets its token from Application Default Credentials, Google's mechanism for finding credentials.

Had the example been cURL, it would need three edits. The base URL becomes the project-scoped `claude.googleapis.com` one, an `Authorization: Bearer` header with a Google access token replaces `x-api-key`, and the workspace ID goes into the URL.